Memory tools let AI agents store and retrieve information outside the context window. They work through file-based systems that persist across sessions. Anthropic's guide "Building Effective AI Agents" recommends memory tools as one of the context management strategies that a successful hierarchical multi-agent system needs, in its discussion of orchestrator agents whose context grows too complex to manage.